Diego maintains a weather-data Model Context Protocol (MCP) server reached over Streamable HTTP. All his tests in the MCP Inspector pass, but he has never changed any connection settings, and he wonders whether he has exercised the 2026-07-28 protocol behavior at all.

He has not. The Inspector's protocol era setting defaults to `legacy`, and edge-case testing of an HTTP server should cover both eras: `legacy` and `modern`, the 2026-07-28 behavior. For an ad-hoc target given at launch, he passes the era as a flag and repeats his tests in each:

```bash
mcp-inspector --server-url https://api.example.com/mcp --transport http --protocol-era legacy
mcp-inspector --server-url https://api.example.com/mcp --transport http --protocol-era modern
```

The flag also accepts `auto`. For a saved server, Diego sets the era in Server Settings or through `protocolEra` in the catalog file, the Inspector's writable server list.